**How the privacy-legal setup interview begins**

Anthropic's claude-for-legal repository on GitHub contains a plugin called privacy-legal, and its `cold-start-interview` skill is the setup conversation that builds a team's practice profile. The command to run it is:

```
/privacy-legal:cold-start-interview
```

The skill's scripted opening sets out a bargain. Claude is to say that it will help with data processing agreements (DPAs), data subject access requests (DSARs) and privacy impact assessments (PIAs), and that it will keep an eye on changes in regulation. Before any of that work, it needs to learn "what kind of privacy shop this is," and the script puts the time at ten minutes.

The opening also warns the user that documents will be requested. There are three of them: the privacy policy, the standard DPA, and one PIA that the user considers good. The script gives its reason in one line: "I'll learn more from those than from anything you tell me."

Privacy specifics do not come first. Part 0, titled "Who's using this, and what's connected," poses three quick questions ahead of them. According to the skill, the answers shape how the plugin works, not what it can do.

The first of these questions asks who will use the plugin day to day and offers three choices:

1. A lawyer or legal professional, meaning an attorney, a paralegal, or privacy ops staff working under attorney oversight.
2. A non-lawyer with attorney access, such as a non-lawyer in the data protection officer's (DPO's) office, a privacy program manager, or a founder who can consult an in-house or outside attorney.
3. A non-lawyer without regular attorney access, who is handling the work alone.